**Q: I'm new to this plugin. When Claude investigates a reconciliation mismatch, where does it get the general ledger details, and what does it look up?**

In the break-trace skill of the GL Reconciler plugin (Anthropic's anthropics/financial-services repository), this is the first step of the trace path, "Pull the GL side". The skill tells Claude to use the internal-gl MCP to fetch the journal entry or posting that produced the general ledger (GL) line in the break row, where a break is a mismatch between the GL and the subledger.

Five details are fetched for that entry: entry id, posting date, source system, batch id and preparer. The record is later compared with the matching subledger transaction, which comes from a separate connector, the subledger MCP.